**Honestly, fifteen minutes of setup questions feels like a lot. Why does the litigation-legal plugin care so much?**

The plugin's `/cold-start-interview` skill has an answer ready for users who push back on the time. Every matter intake, portfolio status and brief draft reads from the configuration the interview writes, so a generic configuration produces generic output: a default risk matrix, a default citation style and a generic privilege-log format. The skill argues that supplying your actual severity bands, settlement authority ladder and brief structure separates "a litigation AI tool" from "a tool that triages and drafts the way you do." It singles out two inputs as especially load-bearing: the pivot fact, if you are firm-side, and the seed documents, meaning the example documents you share during setup.